A message sent from a project's page becomes a Cowork task under Unified Claude in third-party (3P) deployments of Claude Desktop, and it becomes a chat only when the computer is unable to run Cowork. That has been the behavior since 2026-11-03, when v4.16336.0 took away the control that the page had offered, the Chat and Cowork switch.